**Q: Right now my support bot pastes retrieved FAQ snippets straight into the prompt string and asks Claude to mention which one it used. Does the Claude API have something purpose-built for this?**

It does: the `search_result` content block. When you run retrieval yourself and want Claude's answer to cite what you found, you send the retrieved text as `search_result` blocks. The Claude API accepts them in two places, in a user message or inside a tool result.

In the Anthropic Go SDK, one FAQ snippet looks like this:

```go
anthropic.ContentBlockParamUnion{OfSearchResult: &anthropic.SearchResultBlockParam{
    Source:    "https://docs.example.com/faq/exports",
    Title:     "Exporting data",
    Content:   []anthropic.TextBlockParam{{Text: "Exports are available from the Settings page."}},
    Citations: anthropic.CitationsConfigParam{Enabled: anthropic.Bool(true)},
}}
```

With citations enabled on the block, your code reads the cited text from each response `TextBlock`'s `Citations` field.